Legal summaries have to be accurate, and that requirement sets the order in which to try Claude models. Cost enters the decision second: a project whose documents are long or numerous enough to raise budget concerns can test a smaller model, for instance Claude Haiku 5.5. A project just getting started on the Claude API should begin with Claude Opus 5.6.